**Approval prompts in our Claude Managed Agents app can sit unanswered until a reviewer gets back from lunch. Is the runtime clock ticking that whole time?**

Usually it is not. A session that has stopped to wait for a tool confirmation, or for the next message from you, is in `idle` status, and idle time accrues no runtime charge. Only `running` time is billed, at $0.08 USD per session-hour.

Check one thing, though: whether the session uses async tools. With async tools, a session remains `running` as long as other work is still going on, even though one tool call is waiting on your reviewer's answer. During that overlap the runtime is billable. So a slow approval is free when the session is idle, and it is metered when async work keeps the session running.